**Briefing: where the worker-classification skill gets its inputs**

In the employment-legal plugin of Anthropic's claude-for-legal GitHub repository, the worker-classification skill classifies proposed worker engagements. It draws on four kinds of input, and each comes with a rule.

**The user's answer on timing.** A prospective-only hard gate comes before Step 1 intake. Claude is told to ask whether the work has already started. A yes, whatever the form or duration of the engagement, means that Claude is to stop, output the "Out of scope — existing arrangement" block and wait for a response. A no lets Claude proceed to load context.

**The plugin configuration.** The jurisdictional footprint, which reflects the states and countries where the company has employees, and the escalation table are both loaded from this file:

```
~/.claude/plugins/config/claude-for-legal/employment-legal/CLAUDE.md
```

**Matter files and stated facts.** The skill looks at `## Matter workspaces` in the practice-level CLAUDE.md. Disabled is the default for in-house users, and practice-level context then applies. When the feature is enabled but no matter is active, the user is asked to run `/employment-legal:matter-workspace switch <slug>` or to say `practice-level`. An active matter supplies its `matter.md`, and outputs go to `~/.claude/plugins/config/claude-for-legal/employment-legal/matters/<matter-slug>/`. Another matter's files are off limits to Claude unless `Cross-matter context` is `on`. As for facts about the worker, anything the attorney supplies upfront is not to be asked again, and Claude's questions are to cover only the gaps.

**Current legal research.** The skill is not itself a statement of the law. By its own description it teaches the reasoning pattern, and it requires that test formulations, statutory citations, thresholds and carve-outs all be drawn from current research for the jurisdiction that applies.